A freelance illustrator's contract with a board-game publisher fell through the day after the studio tool emailed a link to join Claude. The developer adds a "Cancel access" action in Python and needs it to behave correctly whether or not the link was used.

For a Claude Enterprise organization, the Admin API withdraws an invite with `DELETE /v1/organizations/invites/{invite_id}`, using an Enterprise Admin API key with `write:members`:

```python
client = anthropic.Anthropic()

deleted_invite = client.organization.invites.delete("invite_01QrStUvWxYzAbCdEfGhIj")
```

The result depends on the invite's `status`:

- `pending`: the invite is withdrawn and the link in the email is deactivated.
- `accepted`: the call returns 400, and the right step is to remove the member.
- `expired`: the call returns 400.

The action can check first with `client.organization.invites.retrieve("invite_01QrStUvWxYzAbCdEfGhIj")`, which needs `read:members`, and branch on `status`.